# Worked example: three Claude Code sessions resumed the next morning

A developer left three Claude Code sessions in three project directories. None is running in the background, so each is loaded from its saved transcript.

**Session 1 ended in `auto` mode and used an extra directory.** During the work, the developer had added `../shared` with the `/add-dir` command. Claude Code doesn't restore directories on resume, and the `--add-dir` flag is the way to get them back, including those added with the command:

```
claude --continue --add-dir ../shared
```

The session returns in `auto` on one condition: the account must still meet the auto mode requirements.

**Session 2 ended in Manual mode.** The developer runs `claude --continue` in that project's directory. Suppose a new session there would start in auto mode from the built-in default. The resumed session then stays in Manual. Had a `defaultMode` from a settings file taken effect, Claude Code would have started the resumed session in that mode instead.

**Session 3 also ended in Manual mode, but is resumed non-interactively:**

```
claude -p --resume <session-id> "check the tests too"
```

Here the stored mode plays no part. A resume with `claude -p --resume` or `claude -p --continue` starts in the permission mode that a new `claude -p` run would start in. The result would be the same if the session had ended in `auto` or `bypassPermissions`. Only a session that ended in plan mode can keep its mode on this path, and only on Claude Code v2.1.246 or later under specific conditions, such as passing `--permission-prompt-tool`.